**One function for first drafts and rewrites**

An indie game developer named Yuki generates quest dialogue with Claude. She keeps two nearly identical Python functions, one for first drafts and one for rewrites after notes, and the model's planning remarks keep ending up mixed into the dialogue.

The `generate` function in the Claude Cookbook's evaluator-optimizer recipe (December 2024), a pattern where one LLM call writes and another critiques in a loop, handles both cases. Its `context` argument defaults to an empty string and is placed between the prompt and the task only when it has content. The function returns the pair `(thoughts, result)`, taken from the `<thoughts>` and `<response>` tags. With its print statements omitted, it reads:

```python
from util import extract_xml, llm_call

def generate(prompt: str, task: str, context: str = "") -> tuple[str, str]:
    full_prompt = f"{prompt}\n{context}\nTask: {task}" if context else f"{prompt}\nTask: {task}"
    response = llm_call(full_prompt)
    thoughts = extract_xml(response, "thoughts")
    result = extract_xml(response, "response")
    return thoughts, result
```

Yuki's prompt needs to request both tags.